**Context editing and the advisor tool**

Context editing on the Claude API interacts in two ways with the beta advisor tool (`advisor_20260301`), through which an executor model consults a stronger advisor model. First, `clear_tool_uses` is not fully compatible with advisor tool blocks. Second, `clear_thinking` with any `keep` value other than `"all"` shifts the transcript quoted to the advisor each turn, causing misses in the advisor-side prompt cache, which is enabled by `caching` on the tool definition. Those misses raise cost, while advice quality is unaffected. Setting `keep: "all"` preserves cache stability.